A team running a contract-drafting tool on the Claude API keeps its other encryption keys in AWS and wants the key protecting its Claude data to live there too, under its own control. Customer-managed encryption keys (CMEK) with AWS KMS fit this goal. The setup has three parts: create a key in AWS Key Management Service, give Anthropic access through the key policy, and put the key to use in Claude Platform or Claude Enterprise.

One check comes first. If the Claude Console sidebar shows **Account managed by AWS**, this procedure is the wrong one, and the organization follows the separate CMEK setup for Claude Platform on AWS. Without that sidebar label, the team proceeds with the standard AWS KMS steps.